`server_tool_use` is the part of the `session.usage` event in Claude Managed Agents that holds a session's server tool counts. It has two counters, `web_search_requests` and `web_fetch_requests`. The second one is informational: web fetch is not metered, so `web_fetch_requests` is currently always 0. A zero in that counter therefore says nothing about whether the agent fetched any pages during the session.